**Q: Can my company restrict individual tools on a claude.ai connector rather than the whole connector? And how would I see what's restricted?**

Yes. An organization can put per-tool controls on claude.ai connectors, setting a tool to `ask` (approval on each call) or `blocked` (hidden from Claude). Claude Code reads these controls when it starts and enforces them locally. The exception is the Claude desktop app's local and SSH sessions, where the app handles `blocked` itself and `ask` never reaches Claude Code.

To check a connector's tools, run `/mcp`. In sessions where Claude Code fetches connectors itself (terminal, VS Code, JetBrains and Agent SDK), it shows which setting applies to each tool.